The Nakama agent fleet saved around 60 hours of work, by the estimate Shahboz Ibragimov gave in his October 16, 2026 post. The Anthropic Japan business development representative reached that figure by looking at the fleet's weekly log and counting each task as the time it would have taken him manually. He said he spent the freed time on work agents can't yet do effectively: conversations with customers, outbound strategy, cross-functional projects and helping teammates build their own fleets.